**`AWS default-chain credential resolve timed out`**

This error in Claude Code on Amazon Bedrock means that resolving the AWS default credential provider chain took too long. The resolve that fills Claude Code's in-memory credential cache is limited to 60 seconds by default, and a request fails with this message when a step in the chain stalls. A typical cause is a `credential_process` helper that waits for input it can't receive.